**My OAuth library sends client credentials as HTTP Basic by default. Will that work against `auth.claude.com`, and does the body have to be form-encoded?**

Turn the Basic header off. In Claude Platform OAuth (beta), `auth.claude.com` reads no credentials from an HTTP Basic `Authorization` header, and the pushed authorization request (PAR) endpoint can refuse a request that carries one. Moving them to the URL won't help, since credentials in a query string are rejected. They go in the request body.

On format you have a choice. The PAR, token and revocation endpoints take either JSON or form encoding (`application/x-www-form-urlencoded`). Whichever you pick, set the `Content-Type` header so that it matches the body you send.